A freelance developer named Tomasz has connected an outside service to his coding assistant. He would like the session to hear from that service when something happens there, and he wonders whether his plan permits it.

Claude Code 2.1.349 added subscribing to events from MCP servers, the external servers that give Claude Code extra tools. The feature arrived as an opt-in beta, so Tomasz has to choose to turn it on. It was released for three plans: Pro, Max and Ultra. If his subscription is one of those and he runs 2.1.349, he is eligible. The release note points to https://code.claude.com/docs/en/mcp for the documentation, and it asks users to share feedback on the beta at https://github.com/anthropics/claude-code/issues.